**The append-only conversation loop**

An append-only loop only ever adds to the conversation history. For code migrated to current Claude models, each assistant turn goes into the history exactly as the Claude API returned it, and its thinking blocks, the thinking content within the turn, are passed back unchanged. The rule carries a concrete risk on models with preserved thinking: editing earlier messages there invalidates every later thinking block, and the request can get a 400 error.